**Our MCP endpoint went from `/mcp` to `/v2/mcp` on the same host. Does the vault credential follow along, given that URLs get normalized?**

It doesn't. Claude Managed Agents normalizes URLs before comparing a vault credential's `mcp_server_url` with the MCP server's URL, but the normalization is narrow. The scheme and host are lowercased, and default ports and trailing slashes are stripped.

So `https://mcp.example.com/mcp` still matches `https://MCP.example.com/mcp/`, because only host casing and a trailing slash differ. It does not match `https://mcp.example.com/v2/mcp`, because the path changed. A different subdomain or a different non-default port breaks the match as well.

You need a credential whose `mcp_server_url` has the new path. Without a matching one, the connection is attempted unauthenticated.